An online bike shop has a product-question widget built on the Claude API. The answers are accurate, but shoppers leave before they appear. The developer wants a short list of changes to try.

There are three main ways to reduce Claude's latency, the time it takes to process a prompt and generate output:

1. **Choose the right model.** Pick one that fits the needed speed and output quality. Claude Haiku 5.5 offers the fastest response times.
2. **Minimize prompt and output tokens.** The fewer tokens the model processes and generates, the faster the response.
3. **Stream responses.** Streaming sends output before the full reply is complete, which improves perceived responsiveness.

For the widget, that could mean switching to `claude-haiku-5-5`, removing redundant catalog text from the prompt, asking for two-sentence answers, and displaying text as it arrives.